Three prior bills is the minimum history needed before a vendor's new bill gets its account code automatically, and even then only when those bills agree and the new one contains nothing that contradicts them. Everything else is handed to the business owner on a "needs your call" list, where each entry shows a proposed code plus a single line explaining it. Anthropic's small-business plugin sets this rule for Claude as the confidence threshold in its ap-processor skill.